**Uploading a file and listing every video in Zoom Video Management**

Uploading a file to Zoom Video Management is covered by the write scope `video_mgmt:write:file` and its admin form `video_mgmt:write:file:admin`, listed for the endpoint "Upload file for video management". Listing videos overall is covered by the read scope `video_mgmt:read:list_videos` and its admin form `video_mgmt:read:list_videos:admin`, listed for "List all videos". The Zoom plugin for Claude in anthropics/knowledge-work-plugins records both pairs in `granular-scopes.md`, its reference of granular OAuth scopes.